A yoga instructor wants to save her live classes so members who missed them can watch later, and she asks her developer for start and stop buttons plus a status indicator. Her app runs on the Zoom Video SDK for Web, which can record sessions to the Zoom cloud. The Zoom plugin's video-sdk/web skill, partner-built and found in Anthropic's knowledge-work-plugins repository, marks cloud recording as host only, so the buttons belong on the host's screen. Control goes through the recording client from `client.getRecordingClient()`:

```javascript
const recordingClient = client.getRecordingClient();

await recordingClient.startCloudRecording();
await recordingClient.stopCloudRecording();

client.on('recording-change', (payload) => {
  console.log('Recording status:', payload.state);
});
```

The `recording-change` event reports the status in `payload.state`, and the developer reads that value to update the indicator.